`DIR/notes.md` is the working record kept in the run directory (DIR) by the solo skill of Anthropic's math-proof plugin. Claude is told to write there anything it settles: a lemma and its proof, a reduction, a dead end and why it is dead, or the precise statement now being attempted. Writing to the notes is not finishing, so work continues after each write. After a cut-off message, Claude is to re-read the notes and continue from the last thing written, never starting over.